**What the EFS Terraform setup builds in an AWS account**

Enterprise Frontier Safeguards (EFS) on Claude Platform can use a customer-held Amazon S3 bucket. Anthropic's Terraform setup for it creates a single bucket that holds retained data, transcripts and review files, a KMS key that encrypts the bucket, and seven IAM roles through which Anthropic works. The copy printed in Anthropic's documentation is meant for reading: it carries the placeholder `o-xxxxxxxxxx` where Anthropic's AWS organization ID belongs. Only the file that the Claude Console supplies should be deployed.

The seven roles are ingest, read, maintenance, media-erasure, verify, transcripts and review. All of them are created even when some go unused, so a later decision about what to keep in the bucket requires no update to the setup. Two roles have notable limits. The transcripts role writes under `transcripts/` and lists and permanently deletes files there, yet it cannot read a transcript. The review role also cannot read transcripts, and it cannot write, change or delete your responses. Within that role, deletion is reserved for sessions whose source identity (the label Anthropic uses to name a session's job) is `anthropic-efs-review-removal`.

These limits bind Anthropic's roles, not the account's own administrators. A person in the AWS account who can create IAM roles, or who holds wide S3 and KMS rights, can read transcripts, review files and file metadata, delete files and cut off Anthropic's access. Consider that before sharing the account. CloudTrail data events, once turned on for the bucket, record every delete a role makes and name the role and its source identity. Files removed by lifecycle expiry do not show up in those events.